**Zoom chatbot message content format**

The content format of a Zoom chatbot message nests the text inside a `content` object whose `body` array holds items of type `message`. The Team Chat troubleshooting guide of the Zoom plugin for Claude (anthropics/knowledge-work-plugins) shows a bare `text` field as wrong and the nested shape as correct:

```javascript
// ❌ Wrong
{ "text": "Hello" }

// ✅ Correct
{
  "content": {
    "body": [
      { "type": "message", "text": "Hello" }
    ]
  }
}
```